**Q: I'm new to this. We call Claude both directly and through Amazon Bedrock. Do I use the same model name for Claude Fable 5.2 in both places?**

You need two different values. On every platform except Amazon Bedrock, including the Claude API, the model ID is `claude-fable-5-2`. Coming from Claude Fable 5.1, the Python change looks like this:

```python
model = "claude-fable-5-1"  # Before
model = "claude-fable-5-2"  # After
```

Amazon Bedrock is the exception. There you send an inference profile ID, such as `global.anthropic.claude-fable-5-2`, in place of the plain model ID. Send it to the `bedrock-runtime` endpoint, which is the only Amazon Bedrock endpoint that serves Claude Fable 5.2.